Elena, a technical lead at a translation bureau, is confused: the log labels her company's own new agents as though their organization were unknown, although she has already pinned several colleagues' agents.

In the Claude Tag gateway sample (anthropics/claude-tag-wif-gateway-sample), this happens while the control subject, the connection check's reserved test agent, still holds the example config's placeholder organization ID. Her own unmapped agents then log `organization_not_in_config`, the reason used when the control subject and `organization_principals` entries name other organizations. Her pinned agents do not change this, because other entries under `principals` do not count as naming an organization.

The fix is to replace the placeholder entry with the Control subject from the **Connect a gateway** dialog. A config with neither a control subject nor an `organization_principals` entry behaves differently: every unmapped agent logs `unmapped_subject`.